A test in a language-learning app keeps failing. It asserts that after Claude looks up a flashcard tool in the app's catalog, a counter for that lookup shows up among the server tool usage numbers in the response. The lookup clearly ran, yet the counter is never there.

The test is wrong, and the response is correct. The lookup is the tool search tool, which lets Claude find and load deferred tool definitions through the Messages API. It is not metered as a separate server tool, so `usage.server_tool_use` has no tool search field.

What a search adds appears in input tokens. Each tool definition that the search loads into context counts as input tokens, the same as any other tool definition. The developer should drop the assertion and, to confirm that a search happened, check the response content for a `server_tool_use` block followed by a `tool_search_tool_result` block.